A custom role in claude.ai can let a member of an organization attest on the Security posture page without that member becoming an Owner. More generally, a member's role decides three things about this page: whether the member can see it, whether the member can attest on it, and whether the member can turn it off and on. One condition sits above all roles: no role grants access to the page unless Security posture is available to the organization.